**I assumed Terraform state for Claude Managed Agents just holds resource IDs and maybe hashes of the text. Do my prompts really end up in there?**

They do, and readably. State written by the Anthropic Terraform provider (beta) keeps three kinds of content in plain text: agents' system prompts, memory content, and skill files supplied inline. Whoever can open the state can read them as written.

Choose the state backend accordingly: it should be encrypted and have access control. Secrets follow a different route. They go in write-only arguments, whose names end in `_wo`, supplied from variables declared with `ephemeral = true`. Write-only secrets need Terraform 1.11 or later.